**Q: I'm new to managing, so bear with me. How do you put a measure on the people side of an agentic coding rollout, like morale or how much the non-engineers lean on us?**

Anthropic's article "How to scale agentic coding across your engineering organization" gives three indicators for this. For developer satisfaction, survey engineers about time spent on repetitive versus creative work; the article ties job satisfaction to retention and productivity. For onboarding duration, measure how quickly new hires reach meaningful productivity, since shorter ramps reduce training costs and improve team capacity sooner. For cross-functional efficiency, track how often other teams need dedicated engineering support for prototyping and testing. Reduced dependencies can indicate broader technical capability.